**Questions and answers about the MCP Core Primitives Working Group**

*When was the group chartered, and how far along was its work?*
The initial charter of this Model Context Protocol (MCP) working group is dated 2026-11-11. It listed three active work items. Tool result shape had the status "Problem statement approved", tool result stability had "Problem statement seeking feedback", and the status of tool result audience was to be confirmed. None of the three had a target date.

*What is the shape item meant to deliver?*
It covers two things. One is explicit selection and routing of tool results, independent of their format. The other is discoverable return types, so that a client knows a tool's return type before generating code.

*How often does the group meet?*
It holds one Working Session each week. The session lasts 60 minutes and is used for technical discussion and proposal review.

*Where does the written work happen?*
Proposals are developed in the `modelcontextprotocol/core-primitives-wg` repository on GitHub. The group's Discord channel is `#core-primitives-wg`.

*Does the group handle file operations?*
That topic has its own group. The File Uploads WG works on scoped file operations and filesystem-like resource semantics. The MCP roadmap places this work in Improved Primitives, the same priority area that names the Core Primitives Working Group, and the charter lists File Uploads as a related group.

*Were success criteria set?*
The charter of 2026-11-11 left them to be defined by the group's leads.